# Who checks a tool's input once it streams eagerly

Eager input streaming lets a Claude API client see a tool's arguments as they are generated. In the `anthropic` Python SDK, a manual streaming loop requests it by adding `"eager_input_streaming": True` to each user-defined tool, while tools for the tool runner are declared with `@beta_tool(eager_input_streaming=True)`. The feature moves a duty. The server no longer validates the input, so checking falls to the client.

The SDK's parser is tolerant, and that shapes the checks. It raises `ValueError` solely for JSON that it cannot parse at all. Two other defects pass through without an exception. A truncated input becomes a partial object, and the sign is `stop_reason == "max_tokens"`. Malformed JSON can become a silently shortened object, which is caught by validating the parsed input before the tool executes.

A further question remains after validation succeeds: whether the values are safe to act on. Consider a `write_file` tool whose schema requires the strings `path` and `contents`. The value `../../notes.txt` satisfies that schema while pointing outside the project. Because the model supplies `path`, the application treats it as untrusted and confines it to a root directory ahead of the write:

```python
from pathlib import Path

ROOT = Path.cwd().resolve()

def confined(path: str) -> Path:
    target = (ROOT / path).resolve()
    if not target.is_relative_to(ROOT):
        raise PermissionError("path leaves the project root")
    return target
```

A manual loop therefore applies four checks in sequence. It catches `ValueError` around the stream, inspects the stop reason for truncation, validates the parsed object against the schema, and confines the path.